A group's `rbac_group_` ID, such as `rbac_group_01F3xQqQzXyWvUtSrQpOnMlK`, can be the `{target}` of `DELETE /v1/organizations/plugins/{plugin_id}/installation_settings/{target}` in the Claude Enterprise Plugins API. The request removes the installation setting that this group holds on an organization-owned plugin, meaning the group's own value for who can use the plugin. Members of the group then fall back to the organization-wide value, or to a setting held by another group they belong to.